Private-fund cash movements are an Addepar data set that the alts-brief skill in Anthropic's Claude for Financial Advisors plugin uses when Addepar is connected. They match recent capital calls, contributions and distributions against actual cash-account activity, which answers "did that call clear?" rather than only "was it announced?". The skill relies on the platform's own matches. An item the platform left unmatched is reported as unmatched; Claude is told not to pair it itself.